Looking at one known environment and surveying the existing ones are separate reads in Claude Managed Agents. An admin page written in PHP might first show a listing and then show one entry in detail. Fetching the single entry needs its ID, which goes to `retrieve()`. Producing the listing needs no arguments and is done by `list()`. The Claude PHP SDK places both on the beta client `$client->beta->environments`.

```php
// One environment, by ID
$env = $client->beta->environments->retrieve($environment->id);

// Environments, no arguments
$environments = $client->beta->environments->list();
```